**Post-incident review: the nightly report marked done too soon**

*System.* A TypeScript service runs a nightly sales report in Claude Managed Agents (beta). It uses an outcome, meaning a task plus a rubric that a separate grader scores after each iteration of the agent's work.

*What happened.* The service marked the job complete and moved on to file collection while the agent was still revising the report.

*Cause.* The loop that drains the event stream broke on the first `span.outcome_evaluation_end`. That event only says the grader finished one iteration. That night its `result` was `needs_revision`, which sends the agent into another iteration with the session still running. Just four results end an outcome: `satisfied`, `max_iterations_reached`, `failed` and `interrupted`.

*Fix 1: the exit test.* Outcomes need no special gate. The loop went back to the check that it used before outcomes were introduced:

```ts
if (event.type === 'session.status_idle' && event.stop_reason?.type !== 'requires_action') {
  break;
}
```

The evaluation events are still logged, so the final `result` is on record, but they no longer control the loop.

*Fix 2: collection timing.* The agent writes deliverables to `/mnt/session/outputs/`, and the client fetches them through the Files API with `scope_id` set to the session's ID. The fetch belongs after the session is idle, so it now follows the loop above.

*Also checked.* The `files.list` call with `scope_id` needs the `managed-agents-2026-04-01` header, and the team confirmed that the call carries it. They also noted for a planned move that self-hosted sandboxes have no `/mnt/session/outputs/` directory, so this collection step would not carry over to one.